Two weeks into his first job, Tunde is handed a ticket to put location features into a property rental site. What worries him is less the feature than the groundwork. He does not know how the app should prove its identity to the service, how to wire the client library into existing code, or which mistakes people usually make on a first attempt.

The Amazon Location Service plugin in the Claude plugin marketplace includes reference documentation on those three subjects: authentication setup, SDK integration patterns (ways of connecting a software development kit to an application) and avoiding common pitfalls. This material sits alongside the plugin's help with maps, search, routing and other geospatial features. Tunde uses it by asking Claude to help add location features to his project, for example, "Set up geocoding to convert addresses to coordinates in my app".